**Several AWS accounts sending user profile IDs**

When a team calls Claude on Amazon Bedrock from three AWS accounts and all three send user profile IDs to attribute requests to end customers, three links are needed first, one per account. Every link points to the organization where the user profiles are created. For Bedrock, that is a Claude API organization, with Claude Platform on AWS available as the alternative place to create the profiles.